**Suggest a plugin based on which folder someone is in?**

Claude Code supports that through the `cwd` signal, one of the matchers in a plugin's `relevance` block in `marketplace.json`. Its value is an array of strings, and each string is a glob pattern matched against the session's working directory:

```json
"relevance": {
  "signals": { "cwd": ["infra"] }
}
```

You can list up to 10 patterns, each up to 256 characters. Every pattern matches the directory itself and everything under it. Stay within those limits, because exceeding one invalidates the whole plugin entry and blocks installation from the marketplace until you correct it.